The developer of a video game studio's build tooling wants Claude to work through failing asset imports on its own, while her dashboard sends it instructions and shows its progress. She plans to run everything on the studio's machines, and she wonders whether she must first build a prototype on Anthropic's servers.

Claude Managed Agents is the product for this: it runs Claude as an autonomous agent. The workflow has three steps. She defines an agent, starts a session, and then exchanges events with the agent while it works.

No prototype on Anthropic's side is required. Self-hosted Claude Managed Agents, the option in which she hosts both the service and the sandboxes on her own infrastructure, can be adopted without using the hosted service (the service as Anthropic runs it) first. She requests access through her Anthropic account team.